The invention-intake skill in Anthropic's claude-for-legal repository (ip-legal plugin) weighs more than an invention's technical merits. It reads the company's technology areas of interest from the practice profile, which records where the company files patents and where it does not. The skill states that an invention falling outside those areas "is often a decline even if the technical screen is clean." The wording is "often," so falling outside the areas makes a decline common rather than automatic.